**Suite-level numbers for gating a Claude Code plugin**

A script gating a plugin on `claude plugin eval` usually wants a few headline figures from the JSON result. How many cases reached `--threshold`, out of how many? Read `aggregates.casesPassed` and `aggregates.casesTotal`. What is the average case score over the suite? That is `aggregates.overallScore`. How much did the plugin change scores on average, when cases ran in two arms, with the plugin and without it? The mean `Δ` across cases is stored in `aggregates.meanDelta`.